# Recipe: Putting a Person in Front of a Custom Tool Call

**Problem.** Agents in a Claude Managed Agents workflow run (beta; a run is a background program that coordinates many agents) call a custom tool that your client executes, and some calls need a human decision.

**Solution (Python SDK).** This branch belongs inside `match event.type` in your event loop. `approved_by_user` and `call_tool` are functions that you write.

```python
case "agent.custom_tool_use":
    try:
        match event.evaluated_permission:
            case "allow":
                allowed = True
            case "ask":
                allowed = approved_by_user(event.name, event.input)
                client.beta.sessions.events.send(session_id, events=[{
                    "type": "user.tool_confirmation",
                    "tool_use_id": event.id,
                    "result": "allow" if allowed else "deny",
                }])
            case _:
                allowed = False
        if allowed:
            result = call_tool(event.name, event.input)
            client.beta.sessions.events.send(session_id, events=[{
                "type": "user.custom_tool_result",
                "custom_tool_use_id": event.id,
                "content": [{"type": "text", "text": result}],
            }])
    except anthropic.BadRequestError as error:
        print(f"Answer to {event.name} refused: {error.message}")
```

**Discussion.** `evaluated_permission` decides the path. With `allow` the tool runs at once, with `ask` it runs only after approval, and with any other value it does not run. `event.name` and `event.input` serve twice: they are what the approver sees and what the tool receives.

On the `ask` path the confirmation is sent before the tool executes. A denial sends the confirmation alone, with no tool run and no result event.

The `except` clause exists because the server can refuse a result that arrives late. Logging `error.message` lets the loop carry on with the stream.

**Limits.** The recipe processes one call at a time, and a slow approver exposes two weaknesses. Every other tool call waits until the person answers. And if the call closes during the wait, for example after an interrupt or because the server archived its thread, the recipe still runs the tool.